A data engineer named Tomás opens a large repository in VS Code with several plugins and MCP servers configured. He types a request, waits about a minute, and gets nothing but an error. The logs say `Subprocess initialization did not complete within 60000ms`.

This is a startup timeout. The Claude Code VS Code extension, like an Agent SDK application, launches Claude Code as a separate process and waits for it to report that it is ready. When that report doesn't arrive within the time limit, the extension or application stops the process. The cause can be any of several slow parts of startup: plugins, MCP servers, hooks, disks or the network. Tomás can send a message to try again, and he can click **Show logs** under the error (**View output logs** before extension v2.1.334) to see how far the start got.